Messages with no content, under a chat whose `name` is blank, are what the Compliance API returns to a Claude Enterprise organization after a user deletes that chat in claude.ai. The deletion removes message content, attachments, files produced by tools and artifacts (structured documents that Claude generates in a chat), with certain documented exceptions for what remains. Since there is nothing left to fetch, an export marks the chat as deleted instead of handling it as an update. The field that signals this state is a populated `deleted_at`.